Getting from a command typed in Zoom Team Chat to a message card reply takes four steps with the Chatbot API. First, the command, written as `/yourcommand`, is set up in the Chatbot feature settings. Next, a user runs it in Team Chat. The command text then arrives at the app's webhook in a `bot_notification` event or its equivalent. Finally, the app parses the arguments and answers with a message card. This sequence is the slash-command pattern given by the team-chat skill in the partner-built Zoom plugin for Claude, found in `anthropics/knowledge-work-plugins` on GitHub.